`.changelog/` is the directory in the Anthropic SDK for Rust repository (anthropics/anthropic-sdk-rust) where a pull request adds its changelog entry. The entry takes the form of a new file. As an example, the contributing guide names the file `.changelog/close-socket.md` and gives it a line such as the following:

```
fix(client): close the socket on timeout
```